`ask_user()` (TypeScript: `askUser()`) stands for a function you write yourself to put a question to a person. Anthropic's example `confirm` callable for the beta browser toolset hands it a string naming the member, the page URL and the input:

```python
name = context.member
detail = shown(context.input.to_dict())
page = context.tab_url
where = shown(page) if page else "a tab with no URL"
question = f"Allow {name} on {where}?\n{detail}"
```

`shown()` is a helper that returns `json.dumps(value, ensure_ascii=True, indent=2)`, and `context` is the `BetaConfirmContext` for the pending call.